Filter drivers named in a repository's own git config are switched off before any working-tree read in several kinds of Claude Code session. One trigger is the sandbox, whether it is on, requested in any settings tier or ran this session. Scrub mode is another, as is a session started by the cloud, by Remote Control or by a runner other than the self-hosted one. Desktop withholding the folder's settings counts, and so does an unreadable settings file in any tier. This protection is in the bundled build of the diff mod behind `/diff`, whose kill switch disables it and lets git run those drivers.